# True or False: Offering Enterprise Frontier Safeguards to Customers

Each statement concerns a company setting up its Claude Platform organization to offer Enterprise Frontier Safeguards (EFS). Decide before reading the answer.

**1. One credential serves both onboarding calls and the Admin API calls that connect the bucket.**
False. The bucket and workspace steps follow the Admin API steps for customer-owned storage. Their credential comes from the "Authenticate your requests" procedure; the onboarding credential is the wrong one.

**2. The company's own bucket is registered through the Admin API without a user profile ID.**
True. The registration sends none.

**3. A company using a customer-managed key attaches it right after validating it, as part of connecting the bucket through the Admin API.**
False. At this stage the key is created and validated, and the work stops short of the attach step.

**4. An organization that processes protected health information (PHI) can get EFS.**
False. Such an organization does not get EFS. A company whose customers' traffic includes PHI plans to split that traffic before accepting the EFS terms.

**5. Confirming in the Verification Portal that an organization does not process PHI has a lasting effect.**
True. The confirmation rules out HIPAA readiness for that organization, and it is among the portal choices that are hard or impossible to reverse.

**6. Every company may make that confirmation for its current organization.**
False. One that has both a Business Associate Agreement (BAA) with Anthropic and Legacy Zero Data Retention (ZDR) must not, whether in the portal or through its account team. It uses EFS in a new organization.